**Q: How does the output of one prompt actually get passed to the next in a chain? I'd like to see minimal Python.**

The December 2024 Claude Cookbook notebook "Basic workflows" does it with one variable that is overwritten on every pass:

```python
from util import llm_call

def chain(input: str, prompts: list[str]) -> str:
    result = input
    for i, prompt in enumerate(prompts, 1):
        print(f"\nStep {i}:")
        result = llm_call(f"{prompt}\nInput: {result}")
        print(result)
    return result
```

`result` begins as your original text. Each iteration appends it to the current prompt after `Input:` and sends that through the notebook's `llm_call` helper, so a step sees the previous step's output. The step number and output are printed along the way, and the last output is returned. Treat it as a teaching sample, since it isn't production code.